Claude in Slack became available on October 1, 2025, through the Slack Marketplace for teams on paid Slack plans. Anthropic set out a required order for setup. Workspace administrators, who control organization-wide app approval, must first approve the Claude app. Only after that approval can individual users authenticate, which they do with their existing Claude accounts.